Bird is a plugin listed in the Claude marketplace. With it, Claude can send email, SMS and WhatsApp messages, place calls, verify users and run an agent's inbox. The listing's tagline reads "Send email, SMS, and WhatsApp, place calls, verify users, and run your agent's inbox," and Bird describes itself there as "the communications infrastructure AI agents operate."